With a demo a week away, the developer of a Claude-powered genealogy research agent wants to begin prompt changes today. The eval runs, and further checking feels like delay.

The `/claude-api hillclimb` flow, which improves an app in rounds against a fixed eval, places a gate before round 1: Step 0.5, "Prove the eval can be climbed". Its checks must pass first, and each one targets a measurement failure that has silently wrecked a run. They include:

- showing that the noise floor is no bigger than the headroom or the smallest improvement worth acting on
- probing that the mechanism the score depends on, such as a tool, is actually wired
- recomputing the headline number from per-case values in `results.jsonl`
- spot-checking the grading on baseline failures

These are the must-pass part of a longer eval audit.